Keeping Claude's fetches on known safe domains is the job of `allowed_domains`, a parameter of the Claude Platform web fetch tool. Capping how many fetches happen in one turn is handled by `max_uses`, which the Managed Agents toolset does not include. Preventing URLs in client-side tool results from qualifying for a fetch is done with `url_sources`. All three reduce exposure to data exfiltration, and turning web fetch off altogether is a fourth option.